**Q: Are Anthropic's rules the only ones I need to think about when using Claude through my employer's Team plan, or could there be company rules as well?**

There could be company rules too. An organization may have its own internal policies regarding usage of its Claude for Work plan, which means a Team or Enterprise plan. Whether such policies exist, and what they say, depends on your organization. For guidance, refer to your Primary Owner, the person your organization designated to manage members' Work accounts and all associated data. The same person can give you details of the agreement between Anthropic and your organization, which governs your use of the account.